**`type: hashicorp_vault`**

`hashicorp_vault` is the `secret_store` type that has a self-hosted Claude Managed Agents server write the secrets of new vault credentials to HashiCorp Vault. The block takes an `address` for the Vault server, a `prefix` reserved for these secrets, and a login method. Three login methods exist: `approle`, `kubernetes` and `token_file`. Set exactly one of them.

```yaml
secret_store:
  type: hashicorp_vault
  address: https://vault.internal:8200
  prefix: cma-server/prod/
  approle:
    role_id: <role-id>
    secret_id_file: /run/vault/secret-id
  #kubernetes: { role: cma-server }
  #token_file: /run/vault/token
```